The text you put in a `tool_result` reaches Claude's running Python code as a plain string. If that text is JSON, such as database rows, the code parses it before treating it as structured data. Arguments travel the other way in one dict:

```python
text = await query_database({"sql": "<sql>"})
rows = json.loads(text)
```

One dict in and one string out is the calling convention for tool functions like `query_database` in programmatic tool calling on the Claude API.